Suppose the leading variant in an eval hill-climbing run scored 0.70 on the test set and the next round scores 0.68. The loop notes that another round has finished, but the earlier variant keeps its place as leader, since only a higher test score displaces it. In `/claude-api hillclimb`, both pieces of information live in `_state.json`: the round number is written every round during record-and-report, and `best` is rewritten only on a test-score improvement.